The `/chronology` skill of Anthropic's litigation-legal plugin (repository anthropics/claude-for-legal) covers the case where no research connector is reachable while it is computing deadlines or citing rules. It tells Claude to record that fact in the **Sources:** line of the reviewer note, which is defined under `## Outputs` in the plugin's CLAUDE.md configuration file. The skill is explicit that Claude should not emit a standalone banner for this.